A token request that names no permissions still needs a permission check. When an agent in Claude Managed Agents presents a workload authorization grant, the beta JWT (by request) that carries its identity, and asks for nothing specific, verify that the caller is allowed your server's default scope. When it does ask, verify that it's allowed what it asked for. Customers learn from you which values to request, and those values arrive in the optional `scope` parameter.